To test a month-end report agent for a coworking space, a developer keeps editing the timing to "two minutes from now", waiting, and then changing it back. Last time he forgot the final step.

No schedule edits are needed. His job is a scheduled deployment in Claude Managed Agents (beta, header `managed-agents-2026-04-01`), and deployments have a `run` endpoint that fires them outside their cron schedule. With the Python SDK:

```python
run = client.beta.deployments.run(deployment.id)
```

The call creates a session immediately and writes a deployment run, the record of an attempt to start a session. That record has `trigger_context.type: "manual"`, whereas a scheduled trigger shows `"schedule"`, so his tests are easy to tell apart from real month-end runs. Manual runs also work while a deployment is paused, so he can pause it, test it, and unpause once the report looks right.